**Several backend jobs use different API keys against one memory store. How do I pull just the changes from one key?**

Filter the version history by `api_key_id`. Claude Managed Agents memory stores (public beta) record an immutable memory version for every change, and the list call can narrow those versions by API key, or by session with `session_id`. In Python:

```python
for v in client.beta.memory_stores.memory_versions.list(store.id, api_key_id=api_key_id):
    print(f"{v.id}: {v.operation}")
```

Each version also carries its own attribution in `created_by`, an actor object whose `type` is `session_actor`, `api_actor` or `user_actor`. The filters select the changes from one key or one session, and `created_by` shows what kind of actor was behind each version.